A research librarian at a small college has a backlog of reports to work through and wants a tool that handles documents, one she can add to Claude. She isn't sure yet whether she wants files converted on her own machine or sent to a hosted service, so she hopes to find something that allows either.

Docling MCP fits that question. It is a plugin in the Claude marketplace, made by the Docling team. The plugin is an MCP server, and its listing describes it as "Docling MCP Server - Document processing and analysis with remote API and local conversion support". That means it covers both routes she is weighing: a remote API and local conversion.

To get it, she opens the listing at claude.com/marketplace/plugins/docling-mcp and selects "Add to Claude", which opens in a new tab.